Gathering, making, moving and talking in Minecraft are covered by eight actions in the Agent Battle workshop. Gathering uses `mine_block` `{name, max?}`. Making things uses `craft_item` `{name, count?}` and `smelt` `{input, fuel, count?}`. Movement is `go_near` `{block_name?, entity_name?, pos?}`. Items are handled by `place_block` `{name, against?}`, `equip` `{name, destination?}` and `drop` `{name, count?}`, while `chat` takes `{text}`. Arguments ending in `?` are optional. Every one of these is sent to the mineflayer bot through the bot server's `POST /action` endpoint.